`enforce_rbac`, set to `true` under `litellm_jwtauth` in a LiteLLM configuration for Claude Desktop gateway single sign-on, makes LiteLLM refuse a token that doesn't identify a user. LiteLLM also rejects a user who has no LiteLLM user record, which leaves two options. One is to create each record with the user's `oid` value (`sub` for Okta) as its user ID. The other is to have user records created at first sign-in.

```yaml
general_settings:
  enable_jwt_auth: true
  litellm_jwtauth:
    user_id_jwt_field: oid
    enforce_rbac: true
```